**Getting a user ID for each attestation**

Linking an attestation to the user who made it requires a Compliance Access Key with `read:compliance_user_data` or `read:org_audit`. With either scope, the Claude Compliance API Security posture response can supply a `user_`-prefixed `user_id` alongside the `type` `user_actor`. The scope is necessary but not sufficient: a deleted account, an account in the middle of deletion, or an organization for which the endpoint does not return the attester all leave the value `null`. The field carrying this identity is `attested_by`.